**Briefing for Administrators: Access Controls in the WorkOS Connector**

*Subject.* WorkOS publishes an official connector in the Claude marketplace. It lets users run their WorkOS workspace from Claude through plain-language requests, and it relies on the API that also powers the WorkOS Dashboard. Because the connector can change data as well as read it, administrators should know which limits apply.

*Identity.* Authentication uses OAuth 2.0. Claude acts with the user's own WorkOS identity and permissions. A shared API key is never used, and Claude operates only within a single environment.

*Role scope.* Access is always bounded by what the user's role is allowed to do. An operation outside that role is outside the connector's reach for that user.

*Write capability.* Through the connector, Claude can create and update organizations, manage users and memberships, configure connections, and run other administrative operations.

*Confirmation.* Two categories of action, destructive ones and billing-sensitive ones, require explicit confirmation before they run.

*Admin controls.* Two settings are available to admins:

1. Disable the connector.
2. Restrict the connector to read-only.

*Summary of layers.* OAuth 2.0 determines whose identity Claude uses, and the single-environment limit determines where it acts. The user's role sets what is permitted, admins can narrow the connector to reads or switch it off, and the confirmation step stands in front of destructive and billing-sensitive actions.